**Q: We use Claude Code through Microsoft Foundry and have only ever deployed an older Sonnet. Do we need to do something after updating?**

You do, if you are on Claude Code 2.1.354 (December 21, 2026), which changed the default model on Microsoft Foundry to Claude Sonnet 5.6. The release gave Foundry users two ways to handle it.

The first is to deploy `claude-sonnet-5-6` in Foundry, so that the new default exists for Claude Code to call. The second is to set the environment variable `ANTHROPIC_DEFAULT_SONNET_MODEL` to a model that you have already deployed, which suits a team like yours that wants to keep its older Sonnet for now.